Suppose an earlier tool call returned the address of a report, and the user now wants to know what that report says. The request concerns a particular document whose URL is in the conversation, and a supported model such as `claude-opus-5-6` responds to that situation by retrieving the document. A link that the user supplies directly, as in "Summarize this article: `<url>`", has the same effect. On Claude Platform, the feature that performs this retrieval of webpages and PDFs is the web fetch tool, which a Messages API request enables by listing `web_fetch` in `tools`.